**The `ask` and `deny` values of `evaluated_permission` (Claude Managed Agents)**

`ask` and `deny` are values of `evaluated_permission`, found on the `agent.custom_tool_use` event for a custom tool call. A client that runs custom tools itself, such as one using the Anthropic Go SDK's beta Managed Agents API, reads this field before doing anything else. Under `ask`, the call is confirmed first and the tool runs only afterwards. Under `deny`, the client does not run the tool and sends no result for the call.